**What settings does the summarizing call inherit?**

*New here. My agent has a system prompt, six tools and thinking configured. When I ask for a compaction, which of those apply?*

Whatever you put in that request applies. For on-demand compaction, the beta Claude API feature (header `compact-2026-09-04`) that summarizes a conversation when you ask, the summarization call runs with the request's model, system prompt, tools and thinking settings.

Send the same system prompt and the same six tools that the rest of the conversation uses. On a model with preserved thinking, a mismatch invalidates the thinking in any turns that you keep. The tool definitions are read but no tool is run. Thinking counts toward `max_tokens`, which caps the entire call, so set that limit high enough for the summary; on Claude Opus 5.6, use at least 16,000.